Three colleagues at a small analytics shop start sessions at the same moment and find that only one agent is working while the others wait. Nothing is broken. In the docker-memory demo from Anthropic's claude-quickstarts repository, one poller serves one session at a time.

The reason lies in how the `ant` CLI handles work. It stops a work item as soon as its `--on-work` script returns, so the demo's `on-work.sh` stays attached to the session's container until that container exits. The poller is busy for the whole session.

For three concurrent sessions, they run three pollers, in separate terminals or on separate hosts:

```sh
./start.sh
```

The self-hosted environment is a queue, and it spreads sessions across however many pollers are running.